Each time she adjusts the Snake game on her handheld, a game design student changes one file, and she would like to send only that file over the cable.

The dev loop tooling for the Cardputer Buddy bundle lives in `buddy/scripts/` of the local `build-with-claude` clone, as the cardputer-buddy skill in the cwc-makers plugin describes. Its `push.py` script pushes a subset of files to an M5Stack Cardputer-Adv over USB-serial, with the files named in the `--files` option. For her edit to Snake, the command is:

```bash
python3 buddy/scripts/push.py --port <PORT> --files apps/snake.py
```

She replaces `<PORT>` with the port that `detect.py` reported on its last run, such as `/dev/ttyACM0`. This matches one of the skill's stated uses, which is pushing a single changed `.py` file without re-flashing the device.